An IT administrator keeps an inventory of what each add-on lets an assistant do. A colleague has asked to connect Claude to Seismic, and the administrator needs the exact list of actions before writing the entry.

The Claude marketplace listing for the Seismic MCP Connector for Claude names three tools:

```
generative_search_for_retrieving_contents
generative_search_for_answer_or_summary
generate_livesend_link
```

Two of the three share the prefix `generative_search`, which matches the plugin's stated purpose of connecting Claude to Seismic MCP for generative search. Going by their names, the first retrieves contents and the second produces an answer or a summary. The third, `generate_livesend_link`, is the only one not named as a search.

The administrator copies the three identifiers into the inventory and notes the listing's statement that the connector provides secure authentication and scoped access to Seismic.